**Q: If we apply the HIPAA configuration for local Claude Code and Cowork, do we lose anything? Our team uses Dispatch and Cowork in the cloud.**

You lose both of those. In Claude Enterprise, Cowork in the cloud and Dispatch are not available once the HIPAA configuration is applied to Claude Code (local mode) and Cowork (local mode). That configuration is the organization setting that brings sessions running on a member's own computer under Anthropic's Business Associate Agreement (BAA). Without the configuration, Cowork in the cloud and Dispatch are available to use, but neither is covered under the BAA. In neither setup does the agreement cover them.